**Q: Cowork prerequisites on Windows? Scripting a silent rollout.**

Cowork in Claude Desktop for Windows depends on the Windows Virtual Machine Platform feature. Most endpoint management solutions can install it for you, or you can enable it manually in PowerShell:

```powershell
Enable-WindowsOptionalFeature -Online -FeatureName VirtualMachinePlatform -All -NoRestart
```

Plan for the reboot. Virtual Machine Platform only becomes active once the machine has restarted, and the `-NoRestart` flag deliberately suppresses the automatic restart so that a silent deployment doesn't interrupt anyone. Since the command won't reboot the device, schedule a restart through your management tool. Until that restart happens, the feature that Cowork needs is not in effect.